**Q: With sandbox-runtime, can a command from my Agent SDK agent just ignore the proxy and connect straight out?**

It can't: a connection to an outside host that bypasses the proxy fails. Anthropic's sandbox-runtime, which isolates Claude Code and Agent SDK agents at the OS level, puts commands in a network namespace of their own on Linux and under a Seatbelt profile on macOS. Their traffic goes through a built-in proxy that lets through the domains you configured.

Allowed domains still deserve attention. When the agent holds permissive credentials for one of them, it's up to you to make sure that it can't use that domain to set off other network requests or to exfiltrate data.